**One of our machines reports `files_past_cutoff` greater than zero in Claude Code's retention event. Does that always mean old transcripts failed to delete?**

Not always. In the `retention_sweep` OpenTelemetry event, which covers Claude Code's cleanup of local files past the `cleanupPeriodDays` retention period, `files_past_cutoff` above zero has two possible meanings. The sweep may have failed to delete files past the retention period, or it may have found stale synced skills and plugins folders.

Because of that ambiguity, read it together with `error_count`. An `error_count` above zero means the sweep hit errors while it listed or deleted files, so data past the retention period can remain on the machine.

Both counters arrive as strings, so cast them to numbers before testing whether they exceed zero.